**Resending `inference_geo` with a new model**

`inference_geo` (`inferenceGeo` in Java and PHP, `InferenceGeo` in C# and Go) sits in a Claude Managed Agents (beta) agent's `model` field and pins where inference runs. Omit it from an update to a new model, and the agent loses its pin. There is one exception: if the agent lists other agents that have the same pin, the API returns a 400 error instead. Send the pin in the update, as in this Python call:

```python
client.beta.agents.update(
    agent.id,
    version=agent.version,
    model={"id": "claude-opus-5-6", "inference_geo": "us"},
)
```